Before a design review, an engineering manager named Olu notices that her team compared only four versions of a gearbox cover. She wonders whether a better version went unmodeled simply because each one takes so much handwork.

That concern is the stated rationale for design-space-explore, a skill in the Claude for Manufacturing plugin. According to the skill, modeling one design at a time, by hand, means evaluating three to five options and picking the best of a small set. The skill instead generates many variants at once, directly in the CAD tool the engineer already has open, which is Autodesk Fusion on the desktop. An engineer on Olu's team would open the cover's model, name the parameters and ranges to vary, and confirm the resulting count. The skill then applies each parameter set and produces the batch for evaluation.